A fitness-coaching app routes quick check-ins, weekly plans and long consultations to different Claude models. Its router has a hard-coded list of models whose replies may appear progressively, and the list hasn't been updated for the 5-series.

Messages API streaming, turned on with `"stream": true` and delivered over server-sent events, is a stable feature that works with these 5-series models:

- Opus: `claude-opus-5`, `claude-opus-5-5`, `claude-opus-5-6`
- Sonnet: `claude-sonnet-5`, `claude-sonnet-5-5`, `claude-sonnet-5-6`
- Haiku: `claude-haiku-5-5`
- Fable: `claude-fable-5`, `claude-fable-5-1`, `claude-fable-5-2`
- Mythos: `claude-mythos-5`, `claude-mythos-5-1`, `claude-mythos-5-2`

It also works with `claude-mythos-preview`. The router's list can include all fourteen IDs, so members see text arrive incrementally whichever of these models answers. Several 4-series models support streaming as well.